**Must a shared header list be split?**

All of a newsroom's services use one HTTP client with the same beta headers, including `compact-2026-09-04`. The fact-checking agent is moving to requests that carry only the newest messages, and its developer is preparing a separate client without that header.

A second client isn't needed. The agent is adopting message threads on the Claude API (beta, header `message-threads-2026-08-12`), and `compact-2026-09-04`, the beta header for compaction on demand, can still be sent on a thread.

The restriction applies to the request body, because compaction on demand itself can't be combined with threads. A request that includes `thread` returns a 400 error if it sets the `compaction` parameter or sends a `compaction` block with a `signature`. Only compaction on demand adds that `signature`. Keep both out of the fact-checker's thread requests, or send the full conversation without `thread` when one is required.